**Remote sign-in or running on your computer: two kinds of Claude connector**

Linking Claude to an outside app usually means signing in to a service hosted remotely, since most connectors work that way. A second arrangement exists in the Claude desktop app, where the connector runs on your own computer. That kind is installed as a desktop extension and is called a local connector. Its packaging format is the MCP Bundle (MCPB).